**Reporting cost for particular claude.ai Projects**

When only a few claude.ai Projects matter for a cost report, the Claude API can select them by their exact Project ID, which looks like `claude_proj_...` or `chan_...`. Once such a selection is applied, activity that belongs to no Project drops out entirely. Separate figures for each Project come from `group_by[]=claude_project_id`. The selection itself is made with the `claude_project_ids[]` filter of the beta Get Cost By Dimension endpoint, `GET /v1/organizations/analytics/cost`.